# How to Request a Travel Comparison Spreadsheet from Claude

These steps apply to the Claude app.

**1. Set up web search.** Before starting, toggle Web Search on in the chat bar. If you have the new Claude experience, skip this step: it has no web search toggle, and Claude searches the web when doing so helps.

**2. Give the basics of the trip.** Tell Claude which destinations are on your list, when you plan to travel, and what matters most to you. For example: "I'm planning a June vacation leaving from San Francisco, and I'm deciding between 5 destinations: Lisbon, Reykjavik, Dubrovnik, Kyoto, and Oaxaca."

**3. List the dimensions to compare.** Ask for a spreadsheet that covers the factors you care about. Culture, costs, activities, food, relaxation and ideal trip length are possible choices, and you can add others.

**4. Name the Excel features you want.** Claude can include heat maps, frozen panes, data bars, dropdown filters, conditional formatting, clickable links, cell comments, formulas, charts and more. A short phrase is enough, such as "add heat maps to show patterns" or "include dropdown menus for filtering".

**5. End with a layout check.** Add this sentence to the prompt: "Make sure column widths and row heights accommodate the content, and images are properly sized as small thumbnails that don't overlap text." It prompts Claude to review its own work for common spreadsheet faults, including text that gets cut off, images that cover data, and cells that are too cramped or too spacious. The shorter instruction "verify everything displays correctly" also helps Claude catch these details before you open the file.